Priya, a data engineer, keeps a list of commands that her coding assistant must not run, written as rules in her Claude Code settings. Tired of watching Claude attempt a forbidden action, get stopped and try again, she had taken to pasting the same list into her first message of every session.

Auto mode in Claude Code addresses this directly. Version 2.1.353 (December 18, 2026) changed auto mode so that Claude is shown the block rules in the user's settings, meaning the entries under `permissions.deny`, `autoMode.soft_deny` and `autoMode.hard_deny`. The purpose was for Claude to run into those rules less often; the release promised fewer collisions, not none. The change applied on every provider, so it covers Priya whichever one her company uses. She should keep her restrictions under those three keys and work in auto mode.